eSentire is a managed detection and response (MDR) provider in the cybersecurity industry. Anthropic's customer case study lists it as a medium-sized company located in North America, and says it protects millions of endpoints across thousands of customers worldwide. The company's Atlas platform uses Claude to run autonomous threat investigations. Atlas analyzes signals from four kinds of telemetry, namely endpoint, identity, network, and cloud, in order to catch and contain attacks in minutes.